**Q: `go install` for Anthropic's `ant` CLI completed, yet my shell can't find `ant`. What did I miss?**

The binary lands in `$(go env GOPATH)/bin`, which must be on your `PATH`. This route also requires Go 1.26.11 or later.

```bash
go install github.com/anthropics/anthropic-cli/v2/cmd/ant@latest
export PATH="$PATH:$(go env GOPATH)/bin"
ant --version
```

Two other installers exist for the CLI, which includes a worker for Claude Managed Agents self-hosted sandboxes (beta):

```bash
# macOS, Linux, WSL
curl -fsSL https://platform.claude.com/install/ant.sh | sh

# macOS
brew install anthropics/tap/ant
```

Windows users can run the curl command inside Windows Subsystem for Linux (WSL). After signing in with the CLI inside WSL, run your code in WSL as well so that it finds the sign-in.